When Claude needs to enumerate things in New Relic, it can list accounts with `list_available_new_relic_accounts`, alerts with `list_alert_policies` and `list_alert_conditions`, and change events with `list_change_events`. Fetching a specific item uses `get_entity`, `get_dashboard` or `get_distributed_trace_details`, and statistics come from `get_log_statistics`, `get_metric_statistics` and `get_synthetic_check_statistics`. These ten tools are part of the New Relic connector in the Claude marketplace, which shows Claude only what the connected New Relic user can access.